**`client.files.download()` doesn't match my Java SDK**

*I copied `client.files.download()` from a Python snippet to fetch a code execution output. What's the Java spelling? A teammate needs C# too.*

In the Java SDK, `files` is called as a method: `client.files().download()`. For C#, both names are capitalized: `client.Files.Download()`. The spellings outside Python, TypeScript and Ruby are:

| SDK | Download call |
| --- | --- |
| Java, Rust | `client.files().download()` |
| C#, Go | `client.Files.Download()` |
| PHP | `$client->files->download()` |

Each one corresponds to `GET /v1/files/{file_id}/content` in the Files API and retrieves a file that Claude's code execution tool created. Those files persist until you delete them.